The architecture in the Zoom plugin's AI Integration guide, from Anthropic's knowledge-work-plugins repository, has three stages in a line. It begins with the Zoom meeting. The middle stage is either RTMS, which gives real-time media access, or a bot SDK, and this stage supplies the meeting's audio, video and transcript. The last stage is the AI/ML pipeline, which receives what the middle stage passes along.